Leaders who want best practices for rolling out agentic coding tools across a company, and for moving from a pilot to production use, have a dedicated resource on claude.com. It explains how to transform an engineering organization with Claude Code, an agentic coding tool. That resource is Anthropic's guide on scaling agentic coding across an organization.